Floor plans for an interior designer's sourcing agent live in the application's storage, while the browser that submits them to furniture makers runs in a container with no view of that storage. File paths mean nothing there.

The browser use tool on the Claude API covers both deployment shapes through the optional `file_upload` member, which takes `paths`, `document_ids`, or both, with at least one required. `paths` name files on the filesystem of the executor (the code running the browser) and fit only when it can read the application's files directly, the same condition under which a download's `path` gets populated. This agent fails that test, so it uses `document_ids`, identifiers for files the application has staged for the browser.

The application decides what an identifier means. It should resolve only the ones staged for the current task, restricting them as tightly as it would restrict `paths`.